**Three Marketing Leaders on brand.ai: A Comparison**

Anthropic's case study of brand.ai, a brand management platform powered by Claude, quotes three outside executives. Each stresses a different quality.

| Speaker | Role | Emphasis |
|---|---|---|
| David Corns | Chief Marketing Officer, Opendoor | Quick alignment of partners with brand standards |
| Brian Irving | Chief Marketing Officer, Lyft | Better, faster brand work at global scale |
| Rob Campbell | Chief Strategy Officer, Colenso BBDO | Purpose beyond efficiency |

Corns spoke about everyday output. He said the tool lets Opendoor bring partners into line with its standards quickly "while driving sharper insights, faster briefs, and stronger ideas."

Irving started from the historical cost of the work, which he characterized as manual, time-consuming and expensive, most of all for brands operating globally. No earlier tool he had seen actually understood brand and culture, he said, and he credited brand.ai with powering better and faster work for both marketers and partners.

Campbell contrasted the product with other AI. "A lot of AI is built around optimization and self-serving efficiency. But brand.ai has been born with the desire to liberate," he said, adding that it was "created for inclusivity and understanding."

The theme of freeing people also appears in the company's own stated goals. Co-founder Michael Carter said enterprises currently lose countless hours to "meetings about meetings" under layers of brand bureaucracy, and he predicted that AI tools will eliminate that overhead so teams can build stronger brands. Co-founder Chelsey Susin Kantor said the aim is to make traditional brand books obsolete through a dynamic system in which brands grow and adapt while staying true to their core identity.